**Q: I added two plugin marketplaces to Claude Code, one from GitHub and one from a folder on my laptop. Only the GitHub one appears under `marketplaces/`. Did the other one fail?**

Its absence there is expected. `marketplaces/<name>/` holds the clone or download of a marketplace added from GitHub, another Git host, or a URL. It sits under the plugins root, which is `~/.claude/plugins` unless you set `CLAUDE_CODE_PLUGIN_CACHE_DIR`.

A marketplace added from a local `file` or `directory` source gets no copy in that folder. To check on yours, open `known_marketplaces.json` in the plugins root: its `installLocation` is the path you gave when you added it.